**`mode: "best_effort"` as a fallback credit diagnostic**

`mode: "best_effort"` can be used in a test to find out why a fallback credit token isn't redeemed. Send the token with this mode and read `reason` in the response.

```text
mode: "best_effort"
```

The test request is billed. Fallback credit is a Claude Platform beta, `fallback-credit-2026-07-01`, that lets a refused request be retried on another model without paying to cache the conversation twice.